**Where sensitive tool values appear in Cowork telemetry**

Command arguments, file paths, and other inputs that Claude passes to tools in Claude Cowork can contain sensitive values. A Team or Enterprise organization exports them over OpenTelemetry once tool details are included in content capture, the option controlled by the `otlpContentCapture` device policy. Decisions about how long events are retained and who may access them should account for this. The values are found in the `tool_input` and `tool_parameters` fields.